A service agent is created for a Google Cloud project as a result of enabling `claude.googleapis.com`, the service that serves the API for Claude Models on Google Cloud (Anthropic managed). The agent has role grants, and the product depends on them. Don't remove those grants: without them, Claude Models on Google Cloud (Anthropic managed) stops working in that project.